The decision to stop reading a Claude Managed Agents stream in Go is made inside a type switch, yet the statement that has to end is the enclosing `for stream.Next()` loop. Labeling the loop connects the two. With `events:` on the line above `for`, a case handling one of the Go SDK's beta event types writes `break events` and control moves past the loop.

```go
events:
for stream.Next() {
    current := stream.Current()
    switch event := current.AsAny().(type) {
    case anthropic.BetaManagedAgentsSessionStatusIdleEvent:
        if event.StopReason.Type != "requires_action" {
            break events // exits the for loop
        }
    }
}
```